**Why a months-old snapshot still binds the log**

Whatever checkpoint your Access Transparency transparency log (beta) serves in the future has to be reachable from one you stored earlier. The link is a consistency proof from the stored checkpoint's tree size, and verification fails when that link cannot be made. Because no evidence is stronger than your own dated record of the log's state, save checkpoints to a location you manage, daily for example. The resulting collection is your checkpoint archive.